**Developer questions about the Fulfil connector for Claude**

*Can Claude help with a Fulfil integration?*
Yes. Fulfil is an ERP (enterprise resource planning system) for growing e-commerce brands, and its connector gives Claude model schemas plus API docs for both REST and JSON-RPC. The listing presents this material as the basis for Claude to help write integrations, and debug them, against a merchant's own Fulfil instance.

*What does the connector connect to?*
Each merchant's connection goes to that merchant's own Fulfil subdomain.

*How many tools are there, and what are they called?*
There are 15. Grouped by the first word of each name, they are:

- Six begin with `get`: `get_model_jsonrpc_api_docs`, `get_model_rest_api_docs`, `get_model_schema`, `get_report_page`, `get_report_schema` and `get_table_schema`.
- Two begin with `list`: `list_models` and `list_reports`.
- Two begin with `search`: `search` and `search_fulfil_docs`.
- The remaining five are `discover_tables`, `execute_report`, `fetch`, `query_data_warehouse` and `rpc`.

*Whose permissions does a request use?*
A request uses those of the person asking. It runs as the signed-in user over OAuth and inherits that user's permissions, model access and record rules. Fulfil's listing says that Claude therefore can't see or change anything beyond what the user already could in Fulfil.